**Compaction vs. memory in Claude: same thing?**

They are different mechanisms for different problems, although both work around the fact that Claude's context window has a maximum size.

Compaction deals with one long conversation. When the window nears its limit, Claude summarizes the conversation so far and the summary replaces the history, which lets that single conversation continue beyond the context limit. The summary may drop details.

Written memory deals with separate conversations. Claude writes a note in one conversation, and the note is added back at the start of a later one, keeping important details in context across multiple conversations. Carrying on today's long thread is a job for compaction, while having a preference apply in next week's new session depends on written memory.